**Length and origin of the plugin `description` field (Plugins API)**

The `description` field on a Claude Enterprise Plugins API plugin does not always hold the manifest's text. It can instead be the full `description` of one of the plugin's skills. In that case it may run past 500 characters, the limit for an uploaded manifest's description. It may also differ from `.claude-plugin/plugin.json` in the files downloaded for that plugin version.